"The AI Investment Firm", a guide by Anthropic, states the outcome of using Claude in quantitative research this way: researchers spend more of their time judging which ideas deserve capital. The reason it gives is that Claude handles more of the data exploration, feature engineering, and testing. The guide adds that every trial is logged, so the reported statistics are adjusted for the number of tests run.